The Intuit TurboTax plugin for Claude lets users connect with tax pros, according to its listing in the Claude marketplace. The listing frames this as a step taken when the user is ready for expert help, after suggesting that users start with the plugin's tax estimator. It describes these professionals as "trusted tax pros," and its tagline refers to them as "live tax experts."